Which network and which app did this Claude event come from? The IT lead of a coworking chain wants those answers inside Microsoft Sentinel, next to Wi-Fi and device records. `Activity` objects from the Compliance API's Activity Feed carry fields for joining with a security information and event management (SIEM) system such as Sentinel, Splunk, Datadog or Cribl:

| Field | Join against |
| --- | --- |
| `created_at` | Any source, by time window |
| `actor.ip_address` | Network, VPN and endpoint logs |
| `actor.user_agent` | Endpoint and device inventory; also shows the client app that made the request |

Not every activity has the last two. Some actor types, such as `anthropic_actor` and `scim_directory_sync_actor`, omit both `actor.ip_address` and `actor.user_agent`. The join logic should read `actor.type` first and touch those fields only where the type supplies them.